**Query parameters of `GET /v1/organizations/spend_limit_increase_requests`**

This listing endpoint in the Claude Enterprise Admin API (public beta; Enterprise plans with usage credits enabled) accepts four optional query parameters:

- `status[]`: `pending`, `approved`, or `denied`; repeat it for several values; default all
- `actor_ids[]`: filter by requester with `user_...` IDs; default all
- `limit`: rows per page, 1–1000, default 20
- `page`: the `next_page` value from a previous response

```bash
curl "https://api.anthropic.com/v1/organizations/spend_limit_increase_requests?status[]=pending&limit=50" \
-H "x-api-key: $ANTHROPIC_ADMIN_KEY"
```